Linking a Claude Managed Agents session to its environment depends on one identifier. After `client.beta.environments.create` resolves in TypeScript, the result exposes `environment.id`, recognizable by its `env_` prefix. The session does not take the environment object itself; the ID is copied into the session request, written as `environment_id: environment.id` in the arguments of `client.beta.sessions.create`.